How little Java does a first Claude API call need? One method is enough. It obtains a client, describes the request and sends it, in that order. With the Anthropic Java SDK on JDK 25 or later, that method is `static void main()`, saved in `QuickStart.java` under the project's Java source directory (usually `src/main/java/`). The model constant `Model.CLAUDE_OPUS_5_6` stands for `claude-opus-5-6`.

```java
import com.anthropic.client.okhttp.AnthropicOkHttpClient;
import com.anthropic.models.messages.Message;
import com.anthropic.models.messages.MessageCreateParams;
import com.anthropic.models.messages.Model;

static void main() {
    var client = AnthropicOkHttpClient.fromEnv();
    var params = MessageCreateParams.builder()
        .model(Model.CLAUDE_OPUS_5_6)
        .maxTokens(1000)
        .addUserMessage("How do glaciers form?")
        .build();
    Message message = client.messages().create(params);
}
```